"We have the two values that the polling version used, so what else goes on the new box?" asks an engineer at a dental-supply wholesaler. Its order-checking agent is switching from continuous polling to starting on incoming notifications.

For a webhook-triggered self-hosted worker in Claude Managed Agents (beta), the handler host needs three values:

- `ANTHROPIC_ENVIRONMENT_ID`: the environment ID.
- `ANTHROPIC_ENVIRONMENT_KEY`: the environment key that the worker authenticates with.
- `ANTHROPIC_WEBHOOK_SIGNING_KEY`: the webhook signing key, which is the addition here.

```bash
export ANTHROPIC_WEBHOOK_SIGNING_KEY="whsec_..."
```

The handler is the code that receives webhook deliveries and starts the worker, and it uses the signing key to verify incoming payloads. Export all three on the machine where the handler runs. Webhook triggering works with the Python, TypeScript and Go SDK workers; the `ant` CLI worker doesn't offer it.